Anthropic's channel plugins for Discord, fakechat, iMessage and Telegram are not stored with the company's internal plugins in the `/plugins` folder of anthropics/claude-plugins-official. They share a folder with third-party plugins that entered the repository in the period before submissions moved to claude.ai/directory/manage. That shared folder is `/external_plugins`.